General programming, ML/data-science work and code importing another AI SDK, such as OpenAI's, do not trigger Anthropic's Claude API reference skill. A developer who wants to call it up by hand types its slash command wherever it is installed, alone or followed by prose or a subcommand. This example invokes the `claude-api` skill with its model migration subcommand:

```text
/claude-api migrate
```